**Acting on `/code-review` findings without copy-paste**

*I like the bugs that `/code-review` finds in Claude Code, but I've been fixing them by hand and pasting notes into our merge requests. We're on GitLab, so I figured posting wasn't possible.*

Both steps have a flag, and GitLab is covered. Add `--fix` and Claude applies the findings. Add `--comment` and the findings are posted on the GitHub PR or GitLab merge request.

```
/code-review --fix
/code-review --comment
```

The `/code-review` skill, which checks the current diff or a PR number, branch, or path for correctness bugs, takes three more options: `--include-nits`, `--include-pre-existing`, and `--max-findings`, whose value is a number `n`, `all`, or `default`.